**Q: I've got a spreadsheet of campaign numbers and honestly don't know what patterns I'm supposed to be spotting. What does the marketing plugin's performance-report skill look for?**

Anthropic's marketing plugin lists five things to check in performance data. Directional trends are metrics that go consistently up, down or stay flat over 4+ periods. Inflection points are where performance changed direction, and the question is what happened at that time. Seasonality means predictable patterns by day of week, month or quarter. Anomalies are one-time spikes or drops, where you ask what caused them and whether they are repeatable. Leading indicators are the metrics that change first and predict future outcomes.